**How does Anthropic know the AWS account on our EFS platform application really belongs to us? Do I need to set up anything in IAM?**

AWS vouches for you through outbound identity federation, which lets it confirm to Anthropic that the account is yours. Anyone applying to become an Enterprise Frontier Safeguards (EFS) platform on Amazon Bedrock, serving Claude to their own end customers, turns it on before starting the application:

```bash
aws iam enable-outbound-web-identity-federation
```

On the IAM side, you also need an AWS role whose permissions include both `sts:GetWebIdentityToken` and `sts:TagGetWebIdentityToken`. Once federation is on and the role is in place, start the application for the `anthropic-efs-platform` program with `aws bedrock start-trusted-access-program-account-application`.